An unfamiliar key hash on a checkpoint of Anthropic's beta Access Transparency transparency log, one absent from the published key fingerprints, makes a signature failure a security finding. An upgrade is the remedy only when the checkpoint shows the ECDSA key listed as signing that day and your verifier trusts another ECDSA key; on a planned rotation's switch date, either the old or new key counts, whichever is named. Checkpoints signed from February 5, 2027 also show the ML-DSA-65 hash, irrelevant unless your release includes that key. `axt-verify` prints these hashes as 8 hex digits.